Two agents in a game studio's build pipeline review scripts, one on Claude Sonnet 5.5 and one on Claude Haiku 5.5. The developer left both at their defaults and assumes the comparison between them isolates the model. It does not, because the default effort level (a setting that trades cost for intelligence) differs by model.

In Anthropic's internal defect-search benchmark on Claude Managed Agents, Claude Sonnet 5.5's default effort was `high` and Claude Haiku 5.5's default was `medium`. A run at defaults therefore compares Sonnet 5.5 at `high` with Haiku 5.5 at `medium`. Anthropic's own numbers for these two models alone carry that difference: mean F1 0.760 at $103 per run for Sonnet 5.5, and 0.577 at $25 for Haiku 5.5. The developer should record the effort level next to every score, and choose the level explicitly when the comparison needs the same setting on both sides.